Tool use brings live data into the responses of a Claude customer support chatbot. With suitable tools defined, the chatbot can look up customer information, retrieve the details of an order, and cancel an order on the customer's behalf. Those examples cover both fetching information and taking action, and together they make the support experience more personalized and more efficient for the customer.